**Planning a ticket to move our services to keyless Claude API auth. What should be in place before anyone starts?**

Workload Identity Federation, the keyless option, has three prerequisites:

- The person configuring it holds the admin role in your Anthropic organization.
- You operate an identity provider that supports OpenID Connect (OIDC).
- Each workload is able to obtain an identity token from that provider.

Anthropic also needs the provider's public signing keys, published as a JWKS, in order to verify those tokens. Ordinarily this means a JWKS endpoint that Anthropic can reach. An air-gapped cluster can still federate if you have a JWKS document to paste in place of a reachable endpoint.